**Reordering redirect URIs on a live Sign in with Claude app: review or no review?**

No review. Changing the order of redirect URIs, or removing some of them, never sends a live Sign in with Claude app back to Anthropic for review, and normally nothing has to be on a proven domain for you to do it.

The exception concerns timing. If a review is already in progress, for example after a new app name or logo, every redirect URI change needs the homepage on a proven domain (one confirmed with a DNS TXT record), and removals and reordering count. Sign in with Claude is in beta, and its behavior can change.